Data engineer Wei asks Claude to install a library during a task in Claude Desktop on third-party (3P), and the download times out. The administrator insists that the app's configuration already permits it, and she is right.

Two independent boundaries are involved. The `allowedEgressHosts` key, called the agent egress allowlist, controls what the agent's web-fetch and shell tools can reach. The perimeter firewall controls what the device can reach. A host that the key allows stays unreachable if the firewall blocks it.

So when sandbox web access is configured, the firewall must allow the hosts in `allowedEgressHosts`. If the key includes `$packageManagers`, the in-app **Egress** section lists each host behind that entry, and the administrator can export the list. With public web pages open to Web Fetch, the firewall must also allow the websites that Claude should open.